**A reviewer who can read cases but can't answer them**

At a fan-fiction community, a staff member opens case files in the company's Cloud Storage bucket without trouble, yet saving a reply is refused. The developer is tempted to give her write access to the whole bucket.

Under Enterprise Frontier Safeguards (EFS, in beta), your own team reviews Safety Cases, and the work takes two separate kinds of access inside your organization's folder:

* **To review:** list and read on `transcripts/`, `review-cases/`, `review-summaries/`, `review-notices/`, and `review-responses/`.
* **To respond:** create on `review-responses/`.

She has the first kind and lacks the second. The fix, made in Google Cloud IAM, is to let her create files under `review-responses/` only. Her read access stays limited to those five folders.